Zoom webhooks are configured at app creation time, according to the "Retrieve Meeting Details and Subscribe to Events" guide in the partner-built Zoom plugin for Claude. They are not enabled dynamically when a meeting starts. The guide also corrects the idea to "Create a webhook subscription per meeting": one subscription receives events for all meetings, so per-meeting subscriptions are not how the system works.